**Q: I want to run Research with my custom connector on. Claude will ask me before each tool call like usual, won't it?**

No. Research lets Claude deeply investigate a query by searching hundreds of internal and external sources, and during that process it can invoke tools from your connectors automatically, without further approval. When you combine Research with a custom connector (a link to a remote MCP server), take three precautions. Disable any tools that can take write actions in external applications. Review Claude's approval request carefully, so you know which tools you're granting Claude permission to invoke. Finally, be mindful that Claude may send a large number of requests to your connectors, and consider the impact of that traffic.